**`"\\@username"` and `\@username`**

These are the two escapes that make `ant`, the Claude API's CLI, send a leading `@` as text. They apply in a stdin document or a structured flag value such as that of `--message`, where `@` otherwise marks a file reference. Which one to use depends on the quotes in the YAML or JSON itself, not on the shell's quotes.

```text
YAML or JSON with double quotes:         "\\@username"
YAML with single quotes or no quotes:    \@username
```